**Giving one skill or subagent its own reasoning level**

A particular skill or subagent in Claude Code may need more or less reasoning than the rest of the session. Its markdown file can declare that through the `effort` key in the frontmatter, and the value holds regardless of the level chosen at launch, saved in settings, or selected mid-session:

```markdown
---
effort: low
---
```

The declared level never exceeds a `maxEffortLevel` or organization effort cap, and a set `CLAUDE_CODE_EFFORT_LEVEL` variable replaces it.